The model ID update to `claude-opus-5-6` comes second in a Messages API migration to Claude Opus 5.6. First, check that your platform offers the model. Then change the ID and update any SDK, framework, or gateway that has to recognize it. On Amazon Bedrock, also check your endpoint and regional prefix. On Microsoft Foundry, create a deployment hosted on Anthropic. These steps hold regardless of which Opus or Sonnet model you are leaving.